**Q: How does a clinical-trial-forecast report show that a number is an estimate rather than a reported figure? Tags?**

With words, not tags. The report style guide of the clinical-trial-forecast skill, in Anthropic's anthropics/life-sciences repository, bans machine shorthand in prose. That covers `[derived: …]`, `[estimate]` and `[reported: …]` tags, arrows or slashes doing the work of words, and self-audit lines such as "Verified: …". Provenance, meaning where a number came from, is written out: "our estimate", or "reported in the trial's primary paper".

Checks for misread numbers happen in the verification pass instead of on the page. If that pass finds something wrong, it is fixed or dropped, never annotated in the report.